Small quality-of-life problems tend to get pushed down an engineering team's priority list. Engineers said they were fixing more of these issues because AI made doing so feasible. Anthropic records this finding in its 2026 Agentic Coding Trends Report, which calls such minor, usually deprioritized issues "papercuts" and discusses them alongside productivity gains measured in output volume.